**A conversation before a pilot of self-hosted Claude Managed Agents**

*Priya:* I want to compare a few models on our own server. How do we get in?

*Marcus:* We ask our Anthropic account team for access. Anyone in a Claude Console organization that already has it only needs to sign in to the Console and switch to that organization.

*Priya:* I planned to set `inference.provider` to `anthropic`, so model calls go to the Claude API. Could anything skew the comparison?

*Marcus:* Model fallback could. If a safety classifier declines a request, a different Claude model can answer it. The server requests that by default on `anthropic`, unless the agent pins an inference region. Anthropic picks the substitute, and it might be less capable than the model you're testing.

*Priya:* I need every answer to come from the named model.

*Marcus:* Then set `inference.model_fallback` to `false` and apply the change. Declined requests will end the turn with a refusal. Take the setting out again if we change providers, because the others don't accept it.

*Priya:* I also want fast mode runs, with `speed` set to `"fast"`. My list is Claude Opus 5.5, Claude Opus 4.8 and Claude Opus 4.6.

*Marcus:* Only the first gives you a real fast run. By default the server accepts fast mode for Claude Opus 5.5, Claude Opus 5 and Claude Fable 5.2. Claude Opus 4.8 gets refused, just as on the Claude API. Claude Opus 4.6 is the misleading one, since it accepts the setting and still runs at standard speed. A model gateway using the `anthropic-messages` format has these same defaults.

*Priya:* And the custom tools and MCP tools I build for the pilot?

*Marcus:* Every provider supports them, along with tools that our workers run.